Tom builds an assistant over a furniture maker's assembly manuals. His search returns only row numbers, so he keeps a separate spreadsheet to look up which heading and passage each number stands for.

In the Claude Cookbook RAG (retrieval augmented generation) guide, published July 2, 2024, the Python class `SummaryIndexedVectorDB` removes that lookup step. After embedding the chunks, `load_data` keeps each entire chunk item as metadata alongside the vectors:

```python
self.metadata = data  # Store the entire item as metadata
```

A search result therefore arrives with its heading, its full text and the summary that Claude wrote for it. Calling code reads those fields straight from the result:

```python
results = db.search(query, k=3)
for result in results:
    chunk = result["metadata"]
    print(chunk["chunk_heading"], chunk["text"], chunk["summary"])
```

Here `db` is a loaded `SummaryIndexedVectorDB`. The guide's retrieval function builds the context for Claude from these same three fields.